To get new code to people who installed a Claude Code plugin from your own marketplace (the JSON catalog that lists your plugin), check whether `plugin.json` declares a version. If it does, raise the number and push the change. Anyone who runs `claude plugin update`, or who has turned on auto-update for your marketplace, then receives the release. Pushing commits alone is not enough: users who added the marketplace from its repository keep the old copy until you increment `version`.